Channel managers in Claude Tag, the Enterprise-plan members who set up Claude in specific Slack channels without the Owner role, can be added or removed by two kinds of people. An Owner can do it. A Claude Tag admin, meaning a member whose custom role includes the **Claude Tag Admin** permission, can do it only if that role also sets **Identity & Access** to **Can manage**.